The Code Modernization plugin for Claude Code passes its usage counts through Claude Code's own telemetry, so when that telemetry is off, nothing is sent to Anthropic. The plugin makes no network call of its own and attaches no identifier. For telemetry it writes one file, a small `telemetry-state.json` of hashes kept in its own data folder, which stops the same counts from being sent twice.